`IZoomVideoSDKRecordingHelper` is the object through which cloud recording is controlled in the Zoom Video SDK for Windows. It is obtained by calling `getRecordingHelper()` on the `IZoomVideoSDK` instance. The example in the partner-built Zoom plugin in Anthropic's `knowledge-work-plugins` repository, where `m_sdk` is an `IZoomVideoSDK*`, tests the returned pointer for null before using it:

```cpp
m_recordingHelper = m_sdk->getRecordingHelper();
if (!m_recordingHelper) {
    std::cout << "Recording helper not available" << std::endl;
    return false;
}
```